**Who connects to whom in Zoom event delivery**

Endpoint validation and IP whitelisting are required when Zoom is the party that connects to your application. The Zoom plugin for Claude calls this the push model and assigns it to webhooks. If the direction is reversed, so that you connect to Zoom over a direct connection with no exposed endpoint, the arrangement is the pull model. According to the plugin's `setup-zoom-websockets` skill, that is the model Zoom WebSockets use.